A workload authorization grant is a short-lived JSON Web Token (JWT) used by Claude Managed Agents. It identifies one agent and the organization that the agent belongs to. Anthropic sends the grant to the token endpoint of an OAuth authorization server, and that server verifies it and returns an access token. The agent then reaches the MCP server under its own identity. Workload authorization grants are in beta on the Claude API and available by request.